Access Transparency, offered to eligible Claude Platform customers, includes a beta component called the transparency log, a signed and append-only record of Access Transparency events. Once an organization has Access Transparency enabled, Anthropic maintains one such log for it. The organization reads the log through the Compliance API, authenticating with the same key and scope that it uses for the Activity Feed: a Compliance Access Key with the `read:compliance_activities` scope.